**Certificates** is where an Owner matches and revokes the certificate authority (CA) fingerprints of an install removed from a Claude Enterprise MCP tunnel. Hand over only fingerprints that nothing else needs. Leave every CA you recorded for a remaining install or added host, and any new CA that one of them still has to move to. Revoking a CA in use makes requests fail immediately on each install using it, until an Owner adds it again or you replace it.